A prompt engineer at an electronics store has a long list of instructions for a shopping assistant. For each one she must choose between keeping it always present and loading it only on demand.

Anthropic's guide to commerce agents, dated September 2, 2026, makes frequency the main factor in choosing between the system prompt and a skill. Loading a skill costs a model turn, so anything the agent needs on most turns generally goes in the system prompt.

The guide's starting point is a threshold. Anything relevant to a third or more of traffic, whether anticipated before launch or observed in production, goes in the system prompt, and the rest goes in skills. This depends on how traffic is distributed and on what agent behavior evals show, so she should check the split against her own traffic and evals.